One extra request and response is the usual cost of sending a tool's result to Claude later on the Messages API. For a lookup that returns within seconds, an ordinary result avoids that cost and is the simpler choice. The trade changes for a custom tool that needs minutes, like a build, a test suite or a job running on another system. Those slow tools are what async tools, a feature of select models such as Claude Fable 5.1, are meant for.